Firmware engineers at a smart-thermostat maker pair with a coding agent on Claude Managed Agents. One of them wants a Python script that consolidates what the agent has learned about naming and formatting habits, leaving out notes from chasing individual bugs.

The call is `client.beta.dreams.create`, part of Dreams, a research-preview feature on the Claude API. A dream reads a memory store and past sessions and produces a reorganized store.

```python
dream = client.beta.dreams.create(
    inputs=[
        {"type": "memory_store", "memory_store_id": store_id},
        {"type": "sessions", "session_ids": [session_a, session_b]},
    ],
    model="claude-opus-5-6",
    instructions="Focus on coding-style preferences; ignore one-off debugging notes.",
)
print(dream.id)  # drm_01...
```

Here `inputs` carries the store and the sessions, `model` picks the supported model that runs the pipeline, and the optional `instructions` text steers it. The script reads the new dream's identifier from `dream.id`, which looks like `drm_01...`.